An app that prints every thinking block with text may one day show a closing status line saying that the response was cut off. On supported models, Claude Fable 5.2 for example, a response that stops early can finish this way. The closing note is a progress update, the same kind of block that carries Claude's notes between tool calls. Account for it when you use the Messages API beta `thinking-display-updates-2026-08-18` with `display` set to `"updates"`.